The example-format prompt pattern for Claude has four parts in order: a statement of role and task, input data inside tags, a sample structure introduced by "Output following this example format:", and a closing line naming the items to process. `{{DATA}}` is a placeholder for the real input. A shortened version follows.

```text
As a Market Intelligence AI, your task is to analyze data about our competitors. Here is our competitor data:
<data>
{{DATA}}
</data>

Output following this example format:

<competitor>
  <name>Rival Inc</name>
  <overview>A 50-word summary.</overview>
</competitor>

Now, analyze AcmeGiant and AcmeDataCo using this format.
```